Marek, an operations engineer, put his API key in `.env` and is about to provision the agent for the Linear × Claude Managed Agents quickstart in anthropics/claude-quickstarts. He would like to see what will change before anything does.

Several rules for the `ant apply` command apply here. It does not read `.env`, so he must run `ant auth login` or export `ANTHROPIC_API_KEY`. He should name the directories rather than pass `.`. The `--dry-run` flag shows the plan first. The `--yes` flag skips the confirmation prompt, and the project's `CLAUDE.md` has Claude pass it because Claude has no terminal for that prompt.

```bash
ant auth login
ant apply --dry-run agents environments
ant apply --yes agents environments
```